Dots gathered in the upper-left are the long shots for big money, and dots in the lower-right are the safer bets for smaller awards. Reading the layout this way lets a researcher see several variables without re-sorting a table, because four columns of spreadsheet data have been folded into where each dot sits, how large it is and what color it has. This is how the grant options chart that Claude draws in a Claude.ai chat is arranged.